Not every warning in a tunnel's logs signals a failure. While debugging an MCP tunnel on Claude Platform (research preview), you might see cloudflared, the stack's outbound connector, emit a message that only suggests tuning for the QUIC transport. That message is the warning about UDP receive buffer sizes. It doesn't report an error, so a search for why the tunnel won't connect should move on to the token and the firewall.